The founder of a market-research tool keeps writing one-off scripts for chores: uploading a folder of PDFs one day, hunting for failed agent runs the next. She would prefer to describe each chore in a sentence.

Claude Code can do this by running the `ant` CLI, the command-line tool for the Claude API. The condition is that the CLI is installed and authenticated. Claude Code then runs `ant` commands, parses their structured output, and uses the results to finish the request, with no custom integration code. Her requests can read like these:

* "Upload every PDF in `./reports` to the Files API and print the resulting IDs."
* "List my recent agent sessions and summarize which ones errored."
* "Pull the events for session `session_01...` and tell me where the agent got stuck."